Rafael supports a Windows-only insurance office. His PowerShell script prints the right text when he runs it in his usual window, but the spot above Claude Desktop's message box stays empty, and the log doesn't show what the script said.

The script drives the status line in Claude Desktop on third-party (3P), and the `sessionStatusLine` entries in `main.log` leave out program output. To see the `.ps1` script's own error messages, he pastes these lines into a new PowerShell window. They use Claude Desktop's working directory, `PATH`, options and module path:

```powershell
Set-Location "$env:SystemRoot\System32"
$env:PATH = "$env:SystemRoot\System32;$env:SystemRoot;$env:SystemRoot\System32\WindowsPowerShell\v1.0"
$env:PSModulePath = "$env:SystemRoot\System32\WindowsPowerShell\v1.0\Modules;$env:SystemRoot\System32\WindowsPowerShell\v1.0\Modules"
'{"session_id":"test","cost":{"total_cost_usd":1.24}}' | powershell.exe -NoProfile -NonInteractive -ExecutionPolicy Bypass -File "C:\Program Files\Example\status-line.ps1"
"exit code: $LASTEXITCODE"
```

He swaps in his script's path after `-File`. The final line prints the exit code, and any code other than 0 hides the status line.